**Q: I run Claude Code in auto mode. If my workflow script tells a subagent to do something, the classifier treats that as me asking for it, right? It's my workflow.**

It doesn't. A dynamic workflow script spawns each subagent by passing a prompt to `agent()`, and Claude Code marks that prompt as text the script computed. In auto mode, the permission mode where a classifier reviews actions, this means the prompt is not counted as a request from you when the classifier looks at that subagent's actions. Take this call:

```javascript
agent(`Audit ${file} for missing authentication checks.`, { label: file })
```

The audit instruction reaches the subagent, but the classifier regards it as script output rather than as your own request. Don't rely on wording inside `agent()` prompts to stand in for something you asked.